**Token counting, service tiers and linked billing**

Token counting is the Claude Platform feature that counts the tokens in a message before you send it to Claude. Service tiers let a request use your organization's Priority Tier capacity. Linked billing, a Messages API feature, lets your customers pay for the Claude usage in your product through their own Claude organization.